`/v1/organizations/service_accounts/{service_account_id}/workspaces` is the Admin API path for the explicit workspace memberships of a Workload Identity Federation service account on Claude Platform. It supports `GET`, `POST` and `DELETE`. A `DELETE` targets one specific workspace, so its path ends in `.../workspaces/{workspace_id}`. Explicit memberships cover workspaces other than the organization's default workspace, where each service account is already an implicit member.